**Using your own hosted MCP server in your Claude account**

After you move an MCP server from your machine to a public URL, you can make its tools available in your own Claude account. You do this by adding the server by URL, and it becomes a custom connector. The public address has to exist first, since on claude.ai, Cowork and the Claude desktop and mobile apps the connection comes over the internet from Anthropic's infrastructure. Submitting the server for review so that other people can find it in the directory is a different step.